A startup's CTO notices that vulnerabilities are now being fixed while Claude Code is still writing the feature. He proposes deleting the dependency scanner and static analysis jobs from the build pipeline to speed it up.

Those jobs should stay. The fixes come from Claude Code's security-guidance plugin, which is the in-session layer of a defense-in-depth approach, meaning several overlapping checks at different stages. It catches issues earliest, while code is still in the editor. It covers common vulnerabilities in code Claude writes, and they are fixed in the same session.

The plugin is not a guarantee and does not replace later checks. Its review model can miss issues, and it blocks neither writes nor commits. Static analysis and dependency scanners in CI cover language-specific rules, supply-chain checks and policy enforcement, which the plugin does not attempt.